The train-rows-only filter applies whenever `trajectory/scores.tsv`, the per-case score history across rounds, is read to choose focus cases while hill-climbing a Claude-powered app on an eval. Rows for test cases are dropped before anything is picked. If movement in those rows informed the next change, the held-out signal would leak into the proposal. For the same reason, a change proposal must not reference test cases at all.